When a forward proxy intercepts TLS for a Claude Enterprise MCP tunnel, you can exempt the tunnel client or inspect everything. Under either choice, some organizations must leave `api.anthropic.com` intercepted and must list the organization that owns the tunnel. Those two steps are required of anyone who uses Tenant Restrictions, and the tunnel's owning organization goes in the Tenant Restrictions list.